**Two checks before shipping a request that reasons**

Before releasing a Claude API integration in which Claude reasons ahead of its answers, a developer has two questions to settle. What will be shown of the reasoning if nothing is chosen? What constraints does the request take on? Both fall under thinking configuration, which includes display defaults for the first question and the limits that apply with thinking for the second. Concealing the reasoning saves no money, since thinking tokens are billed as output whether shown or not.